The Long-Horizon Coding Agent Demo (GitHub repository anthropics/riv2025-long-horizon-coding-agent-demo, built for AWS re:Invent 2025 and now archived) has six required environment variables that are not secrets:

| Variable | Meaning |
|---|---|
| `PROJECT_NAME` | Which project to build (`canopy`) |
| `BASE_BRANCH` | Harness code branch (`main`) |
| `CLAUDE_CODE_USE_BEDROCK` | Set to `1` to use the Bedrock endpoint |
| `AWS_REGION` | `us-east-1` |
| `AGENT_RUNTIME_ID` | AgentCore runtime ID |
| `EXECUTION_ROLE_ARN` | IAM role for the container |

The harness is the system that runs the agent, and AgentCore is AWS Bedrock AgentCore, the container runtime it uses.